**I fetched a Claude API user profile expecting `country` next to `name`, and my code can't find it. Where do details like country and onboarding date live?**

They are nested one level down, in the `external_user_details` object. In the example response of the Claude API's Get User Profile endpoint (`GET /v1/user_profiles/{user_profile_id}`), that object holds seven fields:

```json
"external_user_details": {
  "account_status": "active",
  "country": "US",
  "email_hash": null,
  "entity_type": "business",
  "name_hash": null,
  "onboarded_at": "2024-11-02T08:15:00Z",
  "reference_id": "user_12345"
}
```

Read the country from `external_user_details.country` and the onboarding timestamp from `external_user_details.onboarded_at`. The same object carries `account_status`, `entity_type` and `reference_id`. Both `email_hash` and `name_hash` are null in this example, so your code should be able to handle null for them.